**Q: When exactly should my Windows app turn on the mic and camera and show my own video? I'm using the Zoom Video SDK and can't tell which moment is safe.**

Do it in `onSessionJoin`, the callback on your `IZoomVideoSDKDelegate` for having joined the session. The Zoom plugin's "SDK Architecture Pattern" guide in anthropics/knowledge-work-plugins calls this the point where it is safe to start video and subscribe to users. Start audio through the audio helper, start video through the video helper, and subscribe to your own video through the local user's canvas:

```cpp
void onSessionJoin() override {
    sdk->getAudioHelper()->startAudio();
    sdk->getVideoHelper()->startVideo();

    IZoomVideoSDKUser* myself = sdk->getSessionInfo()->getMyself();
    myself->GetVideoCanvas()->subscribeWithView(selfHwnd, aspect, resolution);
}
```

The local user comes from the session via `getSessionInfo()->getMyself()`.